A drug safety physician is preparing a notice to FDA about a liver problem suspected to be caused by his company's experimental drug. He recalls that the company filed two similar notices earlier and asks whether the new one can describe only the latest case.

It has to look back as well. Under 21 CFR 312.32(c)(1), quoted in Section 8.3.6 of the FDA clinical protocol template in Anthropic's clinical-trial-protocol skill, each Investigational New Drug (IND) safety report carries two requirements for the sponsor. First, it must identify all IND safety reports previously submitted to FDA concerning a similar suspected adverse reaction. Second, it must analyze the significance of the suspected adverse reaction "in light of previous, similar reports or any other relevant information." He therefore identifies both earlier reports in the new one and adds an analysis of what the reaction means given them and any other relevant information.